Copying `claude-haiku-4-5-20251001` from a Claude API script into an Amazon Bedrock Converse or InvokeModel call puts the wrong identifier in the request. Those two APIs run on the `bedrock-runtime` endpoint, where models are named in Bedrock's own style. The two forms for Claude Haiku 4.5 compare like this:

```
Claude API:       claude-haiku-4-5-20251001
bedrock-runtime:  global.anthropic.claude-haiku-4-5-20251001-v1:0
```

The value that belongs in the Bedrock call is the second one, `global.anthropic.claude-haiku-4-5-20251001-v1:0`.